Before approving an automation project, a marketing director named Owen asks his team what they would get out of it besides hours saved.

One account comes from Adam Ward, a field marketer at Anthropic, in his August 24, 2026 article about the weekly sales digest he built with Claude Code. Ward said Claude automated a manual process that used to take him hours each Sunday, when he collated updates and turned them into slides. He added that he and his team gained something much better than time: "our output is now more personal, more useful, and more measurable."

He described each message as composed from the recipient's own account list, with three priority actions for the week, and each Monday's send as archived in full. Owen's team can cite this as one marketer's report of his own results.